`document-critique.md`, `diff-review.md` and `code-map.md` are templates that the `playground` skill in Anthropic's claude-plugins-official repository uses to build interactive HTML playgrounds. `document-critique.md` serves document review, offering suggestions with an approve/reject/comment workflow. `diff-review.md` serves code review of git diffs, commits and PRs, with line-by-line commenting. `code-map.md` serves codebase architecture, showing component relationships, data flow and layer diagrams.